/where-things-live, the Claude for Nonprofits skill that maps where an organization's records are kept, has a short list of requirements in Claude Cowork. No documents are required. The user needs only a general sense of where the team keeps each kind of record. Memory should be turned on, and the task should run in the cloud. The skill still runs without memory, but in that case the map isn't saved for later chats.